**MCP Events extension: delivering events to the model**

The MCP Events extension (SEP-3415, created 2026-10-05) leaves open how an arriving event reaches the model. Whether the event came by poll, push or webhook, the client SDK surfaces it to the agent runtime, and what follows depends on the agent framework. The runtime might inject the event into the conversation context, trigger a new agent turn, or queue the event for processing. The extension treats this as an application-level concern and prescribes none of these options.